**Is there any Claude guidance for legal documents? I assumed the use case guides were all about customer service.**

*I build research tools for a law firm. I've seen Anthropic's material on support tickets and chatbots and figured nothing there applied to me.*

The guides go beyond customer service. Anthropic's production guides for Claude Platform include one called "Legal summarization," and it speaks to your kind of work. Claude can summarize legal documents to extract key information and expedite research, and the guide is about building that use case. For a tool that helps researchers at your firm pull the important points out of legal documents and move through their research faster, legal summarization is the guide to open.